Independent tasks that would be slow to do one at a time can be sent to several agents at once, with the results merged afterward, much like fan-out/fan-in in distributed systems. No agent passes work to another. Completion can be quicker provided the tasks have no dependencies, though concurrent API calls cost more and a strategy for aggregating outputs is required. Anthropic's March 2026 article on agent workflow patterns calls this the parallel workflow.